**Q: Which `tool_choice` values are safe if the Claude model doesn't support forcing a tool call?**

Only `auto`, which is the default, and `none`. Forced tool use means one of these two settings, and models without support for it reject both:

```text
tool_choice: {"type": "any"}
tool_choice: {"type": "tool", "name": "..."}
```

The Claude API responds with a 400 `invalid_request_error`:

```text
tool_choice: type "tool" and "any" are not supported for this model.
```

The token counting endpoint enforces the same rule, so code that counts tokens for a request before sending it fails too if it carries a forced `tool_choice`. Update both code paths when you move to such a model.